**Q: I assumed that if QuickBooks had a problem, the call would just throw an error and Claude would notice. So an empty response means there's no data, right?**

Not according to the gotchas file for the business-pulse skill in Anthropic's small-business plugin. It says QuickBooks can return empty results, a sync-in-progress state or an auth error without throwing a hard exception. If Claude reads that silence as "no data," the pulse (the skill's business briefing) skips its Cash section entirely and never tells the owner, who then assumes the business has no QuickBooks data. In the file's bad example, the owner spends 10 minutes reconnecting QuickBooks before realizing it was connected all along and only in a transient state.